User profiles tell Anthropic which end customer is which. On an Enterprise Frontier Safeguards (EFS) platform on Amazon Bedrock, meaning a company serving Claude to its own customers ("end customers") through Bedrock, the platform links each EFS end customer's separate Bedrock project to a separate user profile. EFS is the program that keeps retained prompts and responses in customer-controlled storage. With one profile and one project per end customer, Anthropic can isolate an issue involving one of them from the others.